**Q: Which React errors does the debugging prompt in Anthropic's long-horizon coding agent demo cover, and what does it tell the agent to look for?**

Two React errors are covered in the Debugging Guide at `prompts/DEBUGGING_GUIDE.md` in `anthropics/riv2025-long-horizon-coding-agent-demo`, the archived AWS re:Invent 2025 demo.

For "Too many re-renders," the guide points to three places: a `setState` call made in render, the `useEffect` dependencies, and unconditional state updates. The agent is told to check, verify or look for each.

For "Invalid hook call," it says to ensure that hooks are at the top level, to check for conditional hooks, and to verify that the call is inside a functional component.